# Troubleshooting: surprises at `requires_action` with async tools

These entries apply to Claude Managed Agents (beta) sessions created with `async_tools` set to `{"type": "enabled"}`. In such sessions the agent calls tools from short scripts that it writes and keeps working while calls are open. `requires_action` is the reason a session reports on `session.status_idle` when calls wait on your client.

**The thread went back to `running` although I answered only one of three calls.**
This is expected. `requires_action` doesn't freeze everything until all answers are in. The thread can resume after a subset of your answers, or without any input from you.

**My users' messages sit in a queue until tools finish.**
Your client is probably holding messages whenever it sees `requires_action`, as it did without async tools. Remove the delay and send the message; messages can go out while calls are open.

**The same tool ran twice.**
Check whether you execute calls from the list on idle events. A call can be listed by several of them: the session may idle with `E1`, run to answer a message, then idle with `E1` again. Start work from the call's own event instead, and run each call once.

**I approved a `bash` command and the shell was not as I reviewed it.**
A call waiting for your `user.tool_confirmation` doesn't halt the agent's other work. Plan for the shell's state to change during the wait.

**Am I accruing runtime while a person decides?**
A call that waits on you adds no session runtime once nothing else is running and the session has gone idle. While the session is `running` because other work continues, runtime does accrue.